**Capping agentic turns in a TypeScript Agent SDK call**

A `query()` call in the TypeScript Agent SDK can be bounded by how many agentic turns it may take. The cap is a plain number placed in the options object, and the property stays `undefined` until an application supplies a value. It counts turns rather than dollars; a cost-based stop is the job of the separate `maxBudgetUsd` option. The turn cap itself is called `maxTurns`.

```typescript
const options = { maxTurns: 10 };
```